**Q: I maintain our OpenTelemetry pipeline for Claude Code. After upgrading, some attributes on the API log events came through with a different type. What changed around 2.1.121 and 2.1.122?**

The type change came in Claude Code 2.1.122: numeric attributes on the `api_request` and `api_error` log events are emitted as numbers, where earlier versions emitted them as strings. That release also added a `claude_code.at_mention` log event for `@`-mention resolution. The release before it, 2.1.121, had added three items to LLM request spans: `stop_reason`, `gen_ai.response.finish_reasons` and `user_system_prompt`. The last of these, `user_system_prompt`, is gated behind `OTEL_LOG_USER_PROMPTS`.